An export script written by Anders saves the history of long agent sessions, but the biggest ones stop abruptly at 1,000 entries. He has been slicing sessions into time windows to get the rest.

The List Events endpoint for Claude Managed Agents on Amazon Bedrock (beta header `managed-agents-2026-04-01`), `GET /anthropic/v1/sessions/{session_id}/events`, is paginated. `limit` defaults to 1000, which is also the maximum. Each response has a `data` array of events and, when more remain, an opaque `next_page` cursor that starts with `page_`.

Anders passes that value as the `page` query parameter on the next request and repeats. The stopping condition is absence: `next_page` is omitted when there are no more results, so his loop checks whether the field exists in the response.